A nonprofit's director is the Owner of its Claude Team plan. A grant writer mentions in the hallway that she asked through Claude for a file-storage app to be switched on last week, and the director has no idea where that ask went.

On Team plans, members' requests for connectors (MCP servers from the Connectors Directory) reach Owners in two places. One is **Organization settings > Connectors** (claude.ai/admin-settings/connectors), where a **Requested by your team** section sits above the connector list. The other is the **Requests** tab under **Notifications** in **Organization settings**, which lists each requested connector. Either location offers the same two choices: enable the connector for the organization or dismiss the request. Whichever the director picks, Claude shows the grant writer the outcome when she next opens the connectors directory.